# Model profile: measured cost and accuracy results for Claude Sonnet 5

Each entry below comes from an Anthropic measurement in August 2026 and applies to Claude Sonnet 5 under the stated conditions.

**Inherited prompts.** A prompt audit removes patterns written for older models. On the move from Claude Sonnet 4.6, it lowered the cost per support ticket by 14%. Accuracy differences were within noise, so the benefit to plan for is savings.

**Aggregate questions over a CSV.** Given 1,862 rows of liquor-sales data in the prompt, the model answered about 7 of 25 questions correctly (6, 7, and 7 over three runs on August 19, exact match against pandas). Those runs had no prompt caching, a 4,000-token output cap, and thinking disabled, since the in-context setup cannot complete at the default. The alternative that Anthropic tested, on this model and on Claude Opus 5, is to upload the CSV through the Files API and use the `code_execution_20260120` tool.

**Prompt cache duration.** In a 20-issue triage job with cache reads at $0.20 USD per million tokens, an unpaused session cost $0.60 on the 5-minute cache and $0.70 on the 1-hour cache. With 5% of turns paused, the costs were $0.69 and $0.70. With 10% paused, the 5-minute cache rose to $0.99 while the 1-hour cache stayed at $0.71.

**Keep-alive requests.** These `max_tokens: 1` calls refresh the 5-minute cache during a pause. On August 23 they cost 7.7% less than the 1-hour setting at 5% paused and about the same at 10%. With a pause of 6 minutes or more before every turn they cost more. Claude Opus 5 showed no measurable difference at either share and the same penalty under constant pauses. The 1-hour duration is the setting to use on both models.